An investor reviewing education apps wants to know whether interactive features change how people learn and whether they keep coming back. Richard Zhang, co-founder of Solvely.ai, spoke to both points about Solvely's interactive features, which are powered by Claude Sonnet. On learning, he relayed what users say: concepts that usually take three to five days to understand from textbooks are now grasped instantly. On engagement, Zhang said users spend significantly more time on the platform. Those who interact with visualizations stay longer and feel empowered to learn anything, which leads them to ask more questions and seek more support, driving engagement and retention. The investor should note that both are Zhang's statements, and that the first passes along users' own reports.